A code reviewer on a data engineering team keeps leaving comments about formatting. Her team has written an instruction telling Claude Code to run the linter and formatter, and she wants those checks to happen every time without depending on memory.

Anthropic's advice for automated checks like linting and formatting is to use hooks, which are scripts triggered by events in Claude Code. Hooks enforce the rules deterministically. According to Anthropic's May 2026 article on large codebases, they produce more consistent results than relying on Claude to remember an instruction. The article lists "Using prompts for things that should run automatically" as the common confusion about hooks. For this reviewer's team, the change is to take the linting and formatting rules out of the written instruction and have a hook enforce them.